Retrieving a Zoom meeting's SIP URI together with its passcode is done with the API called Get a meeting SIP URI with passcode. Among Zoom's classic OAuth scopes, two are associated with that API, and both are described as "Get CRC dial string with passcode". Their names are `meeting:write:sip_dialing` and `meeting:write:admin:sip_dialing`. The Zoom plugin for Claude in the anthropics/knowledge-work-plugins repository lists no other API under either of them.